# Side by side: the scaffold and a hand-written eval runner

The Claude API skill's eval workflow needs a runner, the program that feeds test cases to a Claude-powered app and grades the results. A project that owns one already should hold on to it and verify, ahead of the hillclimb loop (repeated rounds of improving the app), that it matches the scaffold's properties. A project starting from nothing copies `shared/evals/report/runner-scaffold.mjs` into its repo and fills in three functions: `loadCases`, `runCase` and `gradeCase`. When neither `node` nor `bun` is installed, a replacement gets written in the project's language.

| Property | `runner-scaffold.mjs` | Hand-written replacement |
|---|---|---|
| Flags | `--variant`, `--model`, `--reps`, `--timeout-s` | keeps `--variant`, `--model`, `--reps` |
| Filenames | rep-aware, with resume | rep-aware, with resume |
| Backoff | jittered | required |
| Time limit | wall-clock ceiling per case | required |
| Failed cases | failure sidecar | required |
| Model check | asserts the served model | not in the required list |
| Harness-integrity gate | built in | implemented by the author |

The gate in the last row guards against unnoticed edits. A replacement computes a sha over its own runner file plus `_state.json.harness_paths`, and on a mismatch it refuses to start. Only the human user can re-approve it, the same rule that governs the scaffold's `--approve-harness` flag.

Changing the language does not change the output contract. A Python or other non-JavaScript runner writes:

- rows in `results.jsonl`
- one transcript per case and repetition at `traces/<id>_rep<k>.json`
- `errors.jsonl`
- variant directories called exactly `baseline` or `v<N>`, such as `v1`

Field names for these files follow the reference in `shared/evals/report/SCHEMA.md`.